**`ANTHROPIC_*` variables and Docker Compose**

`ANTHROPIC_API_KEY`, `ANTHROPIC_AUTH_TOKEN`, and `ANTHROPIC_BASE_URL` are handed by Docker Compose to a self-hosted Claude Managed Agents server whenever they are set in the terminal that runs the Compose commands. The server then makes its model calls with those values. Clear all three in that terminal before running Compose, for example when turning on the preview Files API:

```bash
unset ANTHROPIC_BASE_URL ANTHROPIC_API_KEY ANTHROPIC_AUTH_TOKEN
```